**Who can see a project**

A project is either visible to every organization member or limited to the person who created it plus specified collaborators. The Claude Compliance API reports which case applies in the response to `GET /v1/compliance/apps/projects/{project_id}`: false marks organization-wide visibility, and true marks the restricted case. Projects whose conversations are remote sessions (`is_coordinated` set to true) always show the restricted value. The boolean that carries this is `is_private`.